At a company with a complicated mobile product, a platform engineer notices staff from outside engineering using AI to try ideas in the real app, and she asks whether to build support for them. Spotify's Chief Architect and VP of Engineering, Niklas Gustavsson, described Spotify's response in his Office Hours interview with Boris Cherny, creator of Claude Code. Employees, including non-engineers, had started having Claude and similar tools implement their ideas in Spotify's real apps, which he called "pretty complex beasts of code." They were starting to see signs that they could do it. So, a few months before the interview, Spotify began building out infrastructure to make that simple. The result, he said, was "a very simple way to get going and build an end-to-end prototype in our mobile apps and our backend." The investment followed from what employees were already attempting.